An uncaught exception in a tool-use loop, the code that runs Claude's tool calls from the Messages API and returns their results, stops the loop. With parallel tool calls this costs more than the one failed call. When three calls run at once, one can fail while the other two succeed, and the two good results are lost along with the loop. The failure should be sent back to Claude as a result instead.